At an engineering consultancy, Microsoft 365 sign-in rules check the device that a person is using. The endpoint administrator manages a fleet of Windows and Mac laptops, and he is about to connect Claude Desktop, deployed on third-party inference, to Outlook and SharePoint. He needs an approach that works with those device checks.

Such rules are device-based Conditional Access, and only one of the two Microsoft 365 connectors supports them. The remote connector, hosted by Anthropic, does not, because its token exchange happens on the server side and has no device identity. The local connector, built into the desktop app, supports device-based Conditional Access on managed Windows and Mac devices through brokered sign-in.

He should deploy the local connector. Its `microsoftAuthBroker` setting is where he chooses how users sign in.